When an in-house legal team needs to see where a contract departs from its negotiation playbook, one command flags those deviations. The same command produces redlines, meaning suggested changes to the contract's wording, along with an analysis of the business impact. In the Legal Productivity Plugin from Anthropic, it is invoked as follows:

```
/review-contract
```